A brewery's batch-troubleshooting script, written with the Anthropic Python SDK, reserves a fixed amount of reasoning on Claude Opus 4.6. That is extended thinking, deprecated on the Claude 4.6 models:

```python
client = anthropic.Anthropic()

client.messages.create(
    model="claude-opus-4-6",
    max_tokens=16000,
    thinking={"type": "enabled", "budget_tokens": 10000},
    messages=[{"role": "user", "content": "..."}],
)
```

The owner wants Claude Opus 5.6, which returns a 400 error for `budget_tokens` as all Claude 4.7 and later models do. Adaptive thinking fits, because Claude determines when and how much to think:

```python
client = anthropic.Anthropic()

client.messages.create(
    model="claude-opus-5-6",
    max_tokens=16000,
    thinking={"type": "adaptive"},
    output_config={"effort": "high"},
    messages=[{"role": "user", "content": "..."}],
)
```

The `max_tokens=16000` setting is unchanged and still covers thinking plus response text. The `high` effort value is only an example, not a translation of the 10000 budget; the level should come from Anthropic's recommended levels and comparisons on the brewery's own evaluations.